Picture a SPIFFE workload that fetches one JWT-SVID for an internal service and another for Anthropic. A federation rule that checks only the SPIFFE ID would accept either signed token, because it places no limit on whom the token was issued for. To have Anthropic reject the one meant for the other relying party, request the token through spiffe-helper or the Workload API with a value such as `https://api.anthropic.com`, and always require that same value on the Claude API federation rule through its `audience` matcher.